A desk assistant spends hours copying prices and comments out of messages from dealers and brokers so the team has a record to search. Anthropic's guide "The AI Investment Firm" describes handing that job to smaller Claude models.

In the guide, these models parse four kinds of input: dealer runs, axes, chat and broker emails. They turn that text into two outputs, structured quotes and market color. The outputs then feed two destinations, research and the trading desk's quote history. The guide summarizes the idea as parsers that "turn dealer chatter into structured data", and counts it among its four main use cases for Claude in front-office trading and execution.